**Q: I'm curious how monday.com's leadership talks about going agent-first. Has anyone senior explained why it mattered?**

Daniel Lereya, chief product and technology officer at monday.com, did so in an August 2026 claude.com article. He called the shift to an agent-first product "one of the most significant decisions we've made as a company." In his account, the shift meant fundamentally reimagining what the platform should do, not just adding AI to existing workflows. Lereya said monday's vision is to be the place where people and AI agents work together seamlessly, and he described Anthropic and Claude as trusted partners in helping bring that vision to life.